An outdoor-events scheduler registers several Java classes for Claude to call, and one of them, `GetWeather`, is refused with an `IllegalArgumentException` while the request is being built. The developer would rather let the Claude API decide on that schema. In the Anthropic Java SDK, the beta `MessageCreateParams` builder's `addTool()` validates the JSON schema derived from a tool class by default. Passing `JsonSchemaLocalValidation.NO`, from `com.anthropic.core`, skips the local check for that tool and leaves validation to the API.

```java
import com.anthropic.core.JsonSchemaLocalValidation;
import com.anthropic.models.beta.messages.MessageCreateParams;
import com.anthropic.models.messages.Model;

MessageCreateParams.Builder createParamsBuilder = MessageCreateParams.builder()
    .model(Model.CLAUDE_OPUS_5_6)
    .maxTokens(2048)
    .addTool(GetWeather.class, JsonSchemaLocalValidation.NO)
    .addUserMessage("What's the temperature in New York?");
```

The option exists per tool, so other classes added with the one-argument form are still checked locally. It is useful because the local check is only close to the API's supported JSON Schema subset and rejects, for example, `pattern` and `default`.